A weather station network writes plain-language forecasts with Claude from three services: an ingest service in Rust, a scheduler in Go and a reporting server in Java. Each must run the same two steps around all of its requests, and the engineer keeps looking for a list to put them in.

The steps belong in Anthropic SDK middleware, which runs before a request is sent and after its response is received. All of it is passed when the client is created. With `first` and `second` as the two steps:

- Java chains one call for each: `.addInterceptor(first).addInterceptor(second)`.
- Rust chains as well: `.middleware(first).middleware(second)`.
- Go takes both as arguments of one option: `option.WithMiddleware(first, second)`.

Java's method name uses "interceptor", another word for the same hook. Middleware runs in registration order, so `first` wraps `second` in all three services.